**Which DNS record do I need to add before Anthropic will list my MCP server? Or is it a `.well-known` file?**

Neither one. Listing an MCP server in Anthropic's Connectors Directory, the catalog of connectors used across Claude products, requires no proof that you own the domain, whether through DNS or through `.well-known`. You are probably thinking of the open MCP Registry, which is where the domain-ownership requirement applies. It applies only there and does not carry over to the Anthropic directory, so you can skip that step when the Connectors Directory is the place you're submitting to.